**Trimming context across requests**

Clearing tool uses, removing older thinking blocks and compacting older context are three kinds of edit available on the Claude API's beta `POST /v1/messages`. Their type names are, in that order, `clear_tool_uses_20250919`, `clear_thinking_20251015` and `compact_20260112`. They go in the `edits` array of `context_management`, the body parameter governing context handling over multiple requests, which a request using `compaction` cannot include.

```json
{
  "context_management": {
    "edits": [{"type": "compact_20260112"}]
  }
}
```